`StreamStreaming` is the method on `client.Beta.Sessions.Events` that streams a session's events in the C# SDK for Claude Managed Agents (beta). Called directly, it is lazy: no connection exists until your code starts reading it. Since a stream carries only events that occur after it connects, call the method through `WithRawResponse` and await it before you send any event to the session.

```csharp
var events = client.Beta.Sessions.Events;
using var stream = await events.WithRawResponse.StreamStreaming(session.ID);
// Send events only after this line.
```